**Customer-managed key for a workspace with its own bucket**

A customer-managed key is something that a workspace can use alongside customer-owned storage in Enterprise Frontier Safeguards (EFS, in beta), the arrangement that keeps Sealed Safety Data in a bucket in your own cloud account. Anthropic doesn't require the key, yet it strongly recommends one. It isn't the same thing as your Amazon S3 bucket's own KMS key, so review what it adds beyond that KMS key before you decide.